Code that parses group or Google Drive integration activities from the Claude Compliance API endpoint `GET /v1/compliance/activities` can handle a common set of fields the same way for each. The organization identifiers, `organization_id` and `organization_uuid`, may be absent or null. The `id` and `created_at` strings may be absent, and so may `type`, whose default is the activity name, for example `claude_gdrive_integration_updated`. The shared field that is always present takes shapes such as `UserActor`, `APIActor` or `UnauthenticatedUserActor`, and it is named `actor`.